**Q: OK, so forcing one specific tool is out on Claude Fable 5.2. But surely `tool_choice` type `any` is still fine as a looser alternative?**

It isn't. Both types count as forced tool use, and Claude Fable 5.2 (`claude-fable-5-2`) treats them the same way: a request with `tool_choice` type `any` gets a 400 error, exactly as a request with type `tool` does. Swapping one type for the other therefore changes nothing, and code that depends on either to guarantee a tool call won't work on this model. Remove the forced setting from requests that go to Claude Fable 5.2. The Thinking and tool choice page in the Claude Platform docs is where Anthropic explains this behavior.